Anthropic's SDKs, Google's official Vertex SDKs, and plain HTTP requests are three ways for a developer's server to communicate with Claude on Google Cloud's Vertex AI. An SDK is a software development kit, a library that the server code uses to send the request. Whichever route is chosen, the call comes from the server and not from client-side code, and it carries Google Cloud credentials, a model name, messages, and a max tokens limit.